Scrolling the sidebar on her new computer, Abena, a procurement officer, finds most chats listed once but one contract discussion listed twice. One copy is longer than the other.

She had run both imports that Claude Desktop for Claude for Government offers: the import from Claude for Government Web (the web app) and the zip file exported from her old computer. Running both on the new computer is allowed. If you clicked **Import as my own** for the zip file, a conversation that's in both imports appears once. A conversation you continued on the old computer can appear twice, once as it was in the web app and once with your later messages. Abena's longer copy is the continued one.

She should be careful with **Remove** under **Import history**, since removing an import also deletes imported conversations continued since, and can't be undone.